Marta, a developer at a publishing house, wants her internal dashboard to arrange claude.ai chats by when they last changed. She adds that sort to a request that also names three editors, and the request is rejected.

In the Claude API's compliance endpoints, `GET /v1/compliance/apps/chats` takes an `order_by` parameter with two values. `created_at`, the default, sorts by chat creation time. `updated_at` sorts by last update time, but it is supported only for org-wide queries, which are those that omit `user_ids[]`. Pairing `user_ids[]` with `order_by=updated_at` is rejected, and that pairing caused her error.

To sort by last update, she drops the user filter:

```http
GET /v1/compliance/apps/chats?order_by=updated_at
```

If she needs only the three editors, she keeps `user_ids[]` and stays with the default `created_at` order.